`x-ads-creative-brief` is a skill in the Claude marketplace plugin X Ads - Automations.app, which holds read-only skills for X Ads (Twitter Ads). It tells Claude to extract a supported benefit, a proof point, an action and offer terms from provided sources. Claude then drafts three distinct hooks with one CTA (call to action) each, and for video it includes sound-off captions.